# What the Enterprise Frontier Safeguards storage stack builds on AWS

Enterprise Frontier Safeguards (EFS) on Claude Platform can keep data in an Amazon S3 bucket that lives in the customer's own AWS account. A CloudFormation template sets this up as a single stack. The stack creates one bucket for retained data, transcripts and review files, the KMS key that encrypts that bucket, and seven IAM roles that Anthropic assumes to work with the contents. All seven roles exist in every stack, even when some go unused. Because of that, a customer who later decides to keep another kind of data in the bucket has no stack update to run.

Two versions of the template exist. The one printed in Anthropic's documentation lets a reviewer read each role's policy, but it carries the placeholder `o-xxxxxxxxxx` where Anthropic's AWS organization ID belongs, so it must never be deployed. The deployable version comes from the Claude Console and is deployed exactly as delivered.

A Console check named **Test setup** confirms the result. It and the checks that follow later read the bucket's configuration and try the roles, and some of those tries are designed to be refused. They also write, read and delete one small test object under `verify/` or `safeguards-data/verify/`. The check for transcripts writes and deletes one object under `transcripts/test-setup/`.

Once deployed, the stack's resources are meant to stay as the template defined them. The bucket configuration, the bucket policy, the key's policy, the roles and the role policies are not to be edited. The single exception is setting `ReviewExpiryDays`, the parameter that controls how long review files last. Lifecycle rules are checked as well: removing a required rule, or adding an expiry rule of your own, makes the bucket fail **Test setup** or a later check.